**Narrowing, changing or removing the IP check on tunnel upstreams**

An operator may want the proxy of an MCP tunnel (Claude Platform, research preview) to reach only one subnet, or one host, instead of the RFC1918 private ranges that it permits by default. Listing those IPv4 CIDR ranges or individual addresses in `upstream.allowed_ips` does that. Removing the check altogether is a different choice and cannot be combined with an allow list: the switch for it, which starts as `false`, is `upstream.disable_ip_validation`.